**Q: I set `CLAUDE_CODE_MCP_STARTUP_WAIT_MS` to `0` to skip waiting on MCP servers, yet my first turn still pauses. Isn't zero supposed to turn the wait off entirely?**

Not for every server. The variable, passed through `env`, was added in version 0.3.274 of the Claude Agent SDK for TypeScript to bound or disable (`0`) the first-turn wait for connecting MCP servers. Version 0.3.284 added an exception: the first turn still waits up to 2 seconds for connecting MCP servers that are named in `allowedTools` or by an `mcp_tool` hook, even with the variable at `0`. Look through your `allowedTools` list and your hooks for a server that is still connecting when the first turn starts.